**Name clashes on older Claude Code versions**

On a Claude Code version earlier than v2.1.346, a custom skill or command that shared a reserved name with the built-in `/ship` or `/steward` was reported with wording that starts `Not loaded`. The remedy has two steps: pick a different name for your skill or command, and restart Claude Code afterward. The exact lines to recognize are `Not loaded: custom /ship, /steward`, `Not loaded: a custom /ship`, and `Not loaded: your /ship`.